**Using tool search, context editing and programmatic tool calling together**

Tool search, context editing (in beta) and programmatic tool calling can all be used in the same AI agent, because each cuts something different from what Claude reads. An agent that finds out why an online store's payments are failing could use all three. Tool search would keep most of its 60 tool definitions out of what Claude reads. Context editing would clear the logs that Claude no longer needs. Programmatic tool calling would pass Claude only the 3 services that fail most.